Nothing in a music school's lesson-plan plugin looks suspicious, yet the automatic check ended in an error without listing a concern. Two teachers had each added a file to the Git repository, one named `Read.md` and the other `read.md`.

In Claude Platform's Plugins API, the version's `content_scan` shows `status` `errored` and `reason` `scan_invalid_archive` (hyphens replace underscores for requests that send the `ce-plugins-2026-09-01` beta). The scan refused or could not process the archive, so running it again does not help. Change the files and store a new version.

One known cause is two paths that differ only in letter case, Unicode normalization, or trailing dots and spaces; rename one of the files. Very repetitive content is another cause. For a Git-synchronized plugin like this one, make the rename in the repository, and the next synchronization stores the new version.